Revax, an AI tax research assistant for accountants and professional tax advisers, accepts any tax, accounting-compliance, or HMRC-related question, according to its Claude marketplace listing. The topics that the listing names are VAT, income tax, corporation tax, CGT, IHT, payroll and NIC, stamp duty, R&D relief, self-assessment, and tax procedure.